**The `mcp__server__*` wildcard**

`mcp__server__*` is a wildcard syntax for MCP tool permissions in Claude Code. It matches all tools from one MCP server, with `server` standing for that server's name, and it can be used to allow or to deny them:

```
mcp__server__*
```

Claude Code added the syntax in version 2.0.70, released December 15, 2025.